**Which matters for the noise in my Claude app's eval pass-rate: the number of cases or the number of runs per case?**

Their product does. The noise floor of a pass-rate is about `1/sqrt(n·reps)`, where n is the number of cases and reps is the number of repetitions per case. In Python:

```python
from math import sqrt

n, reps = 25, 2
print(1 / sqrt(n * reps))  # about 0.14
```

So 25 cases with 2 reps gives noise of about ±14 points. Raising either factor lowers the figure, and the square root means that halving the noise takes four times the product. The formula is an approximation, and it applies to a pass-rate.